An Illinois deadline entered through `/legal-clinic:deadlines` gets no effective plausibility check while the state's typical ranges remain unfilled. The skill, part of the Claude for Law School Clinics plugin in Anthropic's claude-for-legal repository, can still accept entries, but each one it accepts is flagged. This lasts until the clinic's supervisor fills in the Illinois bands file, `legal-clinic/references/plausibility-bands/IL.md`. The flag on every accepted entry reads `warnings: no-plausibility-band`.